The MCP Enterprise Interest Group (Enterprise IG) and the Security IG, two Model Context Protocol community groups, share an interest in runtime security, tool poisoning and credential management. They approach these topics from different sides. The Enterprise IG looks at the organizational and governance dimensions, and the Security IG works on threat models and protocol-level mitigations.